# Troubleshooting Checklist: No 720p in the Zoom Meeting SDK for Web

When a meeting embedded with the Zoom Meeting SDK for Web stays below 720p, these questions cover the conditions given in the Meeting SDK web reference of the Zoom plugin for Claude (anthropics/knowledge-work-plugins).

**Does the browser support video?** Call `checkSystemRequirements()` on the SDK client. The returned object reports support for video, audio and screen share in its `video`, `audio` and `screen` properties.

```javascript
const compatibility = client.checkSystemRequirements();
console.log('Video supported:', compatibility.video);
```

**Is SharedArrayBuffer available?** SharedArrayBuffer is required for 720p, and also for gallery view and virtual background. One expression tests for it:

```javascript
const sabAvailable = typeof SharedArrayBuffer === 'function';
```

If the result is false, configure the server to send the two headers known as COOP and COEP:

```
Cross-Origin-Opener-Policy: same-origin
Cross-Origin-Embedder-Policy: require-corp
```

**Is the Zoom account set up?** Two of the four requirements for 720p lie outside the code. Zoom Support has to be contacted to enable it on the account, and "Group HD" has to be enabled in the Zoom profile settings.

**Are the network and the machine coping?** A solid internet connection and low CPU usage make up the fourth requirement.

**How many people are in the meeting, and how many have video on?** The listed tiers allow up to 1080p in 1:1 calls and up to 720p in small groups of 2-4, while larger meetings are adaptive. The reference also flags a key limitation: once a third participant turns video on, quality falls back to standard definition.